**Briefing: Claude Platform on AWS reaches general availability**

Anthropic's changelog announced that Claude Platform on AWS is generally available. The offering lets AWS customers use the full Claude Platform through AWS, and Anthropic describes it as the full set of Claude Platform features combined with AWS authentication, AWS billing, and AWS commitment retirement. Commitment retirement here means that what a customer pays for Claude counts toward the spending commitments it already has with AWS.

Three AWS mechanisms handle the account side. A customer signs in to the service with AWS IAM, the AWS identity and access service. Activity is audited with CloudTrail, the AWS audit logging service. Charges arrive on a single AWS invoice, and that invoice counts toward the customer's existing commitments.

On the feature side, Claude Platform on AWS covers the Messages API, the Files API, and the Message Batches API, along with Claude Managed Agents, Agent Skills, tool use, and code execution. Anthropic also states that new features and betas arrive on Claude Platform on AWS on the same day they reach the Claude API, so an AWS customer is not placed on a later release schedule for them.